Knowing which object a question belongs to saves time in Claude Managed Agents. Anything about reuse, cloud config, networking config or the related management endpoints is an environment matter. Whether work can be resumed, how status changes, and what idle or terminated signifies are session matters. Listing versions, archiving, updating and creating are the lifecycle operations of the agent.